One request gives a monitoring tool the full queue picture for a self-hosted Claude Managed Agents environment (beta): `depth`, `pending`, `oldest_queued_at` and `workers_polling`, inside an object marked `"type": "work_queue_stats"`. A terminal user gets it with `ant beta:environments:work stats`. PHP code calls `$client->beta->environments->work->stats()`, Java and Rust code `client.beta().environments().work().stats()`, Go and C# code `client.Beta.Environments.Work.Stats()`, and Python, TypeScript or Ruby code `client.beta.environments.work.stats()`. Over HTTP, the endpoint is `GET /v1/environments/{environment_id}/work/stats`.